**Letting Claude Code upgrade itself under Homebrew or WinGet**

Homebrew and WinGet users can opt in to background upgrades of Claude Code instead of typing the command themselves. The upgrade touches the Claude Code package alone and, if it succeeds, ends with a restart prompt. Two limits apply. Windows locks the executable while Claude Code runs, so a WinGet upgrade can fail, in which case the manual command is displayed. Installs from apt, dnf, or apk stay manual, since their upgrade commands need elevated privileges. To opt in, set `CLAUDE_CODE_PACKAGE_MANAGER_AUTO_UPDATE` to `1`.